**Tapping through an app yourself while Claude stays out**

You can operate a simulated iPhone or iPad by hand while Claude has no access to it. That state holds at least until the desktop app restarts; afterward, in Bypass permissions mode, Claude might use the device unprompted. Getting there means cancelling the permission request: choose **Cancel** next to **Always allow**, or, when the screen offers **Continue** instead, click that and then **Cancel** in the next dialog. The permission screen opens from the **Attach simulator** button in the iOS Simulator pane, a macOS public beta in Claude Code Desktop.